After a three-day traffic surge on a concert-ticketing assistant, the on-call engineer wants minute-by-minute Claude request counts for the whole period and plans to fetch them in one call.

`GET /v1/organizations/analytics/usage`, part of the beta Usage and Cost Analytics API on Claude Platform, limits how much time one request may cover. The usual maximum is 31 days, but with `time_bucket_width=1m` (one-minute buckets) it drops to 24 hours. Three days of minute data therefore takes at least three requests, each with its own `starting_at` and `ending_at`, joined afterwards.

Every request needs `starting_at`. The value must fall on or after 2026-01-01 and also within the last 456 days. `GET /v1/organizations/analytics/cost` follows the same range rules, so a 60-day cost review after the surge has to be split into pieces of 31 days or less.